A developer at a furniture retailer is building a support agent that has to check delivery slots. The scheduling logic already lives in the company's own code, and she wants the agent to ask for an answer without that logic being moved anywhere else.

Custom tools in Claude Managed Agents (beta, header `managed-agents-2026-04-01`) fit this need, because a custom tool is one that the developer's own code runs. The exchange is a pair of events. When the agent wants the tool, it emits an `agent.custom_tool_use` event and then waits. Her code looks up the delivery slots and sends back a matching `user.custom_tool_result` event, which is what the agent is waiting for. If she runs a self-hosted sandbox, the worker in that sandbox can be the code that answers these events.